**Is it true that people stop barking short commands at ASAPP's GenerativeAgent once they've been chatting with it a little while?**

Yes, that matches what Anthropic's ASAPP case study reported. Customers using GenerativeAgent, ASAPP's Claude-powered automated customer service solution, quickly moved from terse, command-like input to full, natural conversations within just a few exchanges. Nirmal Mukhi, VP of AI Engineering at ASAPP, described the habit they start with: "As humans, we're used to speaking with automated systems in certain ways. We expect a very rigid, menu-driven system." The case study also says the platform maintains context throughout a conversation, so customers don't have to repeat information they have already given.